`far-end-camera-response-control` delivers the response to a camera control request in the Zoom Video SDK for Web. Its payload contains `userId` (number), `displayName` (string) and `isApproved` (boolean), along with an optional `reason` whose type is `FarEndCameraControlDeclinedReason`. The events reference in the Zoom plugin, a partner-built Claude plugin, lists the event with this signature:

```typescript
client.on('far-end-camera-response-control', (payload: {
  userId: number;
  displayName: string;
  isApproved: boolean;
  reason?: FarEndCameraControlDeclinedReason;
}) => {});
```